# What a Python App Gains and Gives Up When It Moves to the Claude Agent SDK

An agent built on the OpenAI Agents SDK can be ported to the Claude Agent SDK without rewriting its business logic, but the two frameworks distribute the work differently.

**The runtime.** The Claude Agent SDK and Claude Code share one runtime. A ported app therefore starts with the built-in Read, Edit, Bash and Grep tools, a layered permission system that gates what the agent can touch, and automatic prompt caching. It also gets direct access to the event stream, which supports streaming progress to a user or intercepting a run partway through.

**The cost per tool.** Tool definitions in the Claude Agent SDK are explicit. The developer declares each tool's schema, and the SDK does not infer it by introspecting type hints. Most ports end up with more boilerplate for each tool and less boilerplate everywhere else.

**The loop.** In the OpenAI Agents SDK, one call such as `Runner.run(agent, msg)` runs the agent on a message. The Claude counterpart is `ClaudeSDKClient`, used as a context manager, and the developer drives the loop. A second entry point, the `query()` function, is stateless.

**Observability.** The OpenAI Agents SDK includes a built-in tracing dashboard. The Claude Agent SDK is instead native to OpenTelemetry (OTel), and its export plugs into an observability stack that a team already operates, such as Grafana, Datadog or Honeycomb.

A team estimating a port should expect the tool wrappers to grow, the run call to become a client block, and tracing to move from a dedicated dashboard into its own stack.